**Q: Besides type and name, what else can go on a bash tool entry? Does it differ between the two versions?**

It doesn't differ. In the beta Claude Messages API, `bash_20241022` and `bash_20250124` take the same five optional fields:

- `allowed_callers`, an array of caller strings
- `cache_control`, which may also be null
- `defer_loading`, a boolean
- `input_examples`, an array of maps
- `strict`, a boolean

Since none of them is required, an entry with only `type` and `name` is complete. This one sets three of the optional fields:

```json
{
  "type": "bash_20250124",
  "name": "bash",
  "allowed_callers": ["direct"],
  "defer_loading": false,
  "strict": true
}
```

Swapping the `type` to `bash_20241022` leaves every other field in that example valid.